# Three people, one MCP tunnel: the division of labor in Claude Enterprise

Bringing an MCP tunnel into service in Claude Enterprise takes three participants, and each of them has a different job. An MCP tunnel links claude.ai to your MCP servers through a tunnel stack that you deploy, for example on Kubernetes with Helm.

**The engineer** deploys the stack and works out each connector URL. One custom connector is needed per MCP server. The URL is assembled from the route name, the tunnel domain shown on the tunnel's page, and the server's path. Route `docs`, domain `abc123.tunnel.anthropic.com` and path `/mcp` produce `https://docs.abc123.tunnel.anthropic.com/mcp`. Adding the connector is an Owner's job, so the engineer passes along the URL, the authentication settings to choose, and the OAuth client ID if there is one.

**The Owner** (an Owner or Primary Owner) works in claude.ai. Under **Organization settings > Connectors**, the Owner clicks **Add** or **Add connector** and picks the custom connector option, selecting **Web** if the dialog asks for a type. After supplying the URL, name and authentication settings, the Owner clicks **Add** and leaves **Tunnel OAuth configuration** off. Some deployments replace these steps, namely certain cases where the OAuth authorization server is inside your network or its source-IP allowlist blocks Anthropic.

**A member of the organization** performs the test. The member finds the connector in their own connector settings in claude.ai, signs in with **Connect**, and asks Claude to use one of its tools. The engineer then has 2 minutes to read the log of `mcp-proxy`, the stack's proxy.

The member's part is the decisive one. Ready pods and `relay authenticated` log lines tell the engineer that the connection is up, but the tunnel domain and the certificate are proven correct by that tool call alone.